**Is there a flag to make Claude Mythos 5.1 actually return the words of its reasoning? I turned on adaptive thinking in Go and assumed that was enough.**

Turning thinking on and seeing its text are separate choices. On Fable 5/5.1/5.2, Mythos 5/5.1/5.2, Opus 4.7+ and Sonnet 5+, display is opt-in: the default is omitted, which means the thinking text comes back empty. With the Anthropic Go SDK you opt in through the `Display` field of the adaptive parameter:

```go
adaptive := anthropic.ThinkingConfigAdaptiveParam{
    Display: anthropic.ThinkingConfigAdaptiveDisplaySummarized,
}
thinking := anthropic.ThinkingConfigParamUnion{OfAdaptive: &adaptive}
```

Assign `thinking` to the `Thinking` field of `anthropic.MessageNewParams`. The text then arrives in the `Thinking` field of each `anthropic.ThinkingBlock` in the response content.